Refused jobs in a document-translation pipeline go into a queue that drains every quarter of an hour. Each job stores the token from its refusal so that the retry on another Claude model gets credit for cached input. The retries keep failing with a 400:

```text
fallback_credit_token: has expired; retry without it
```

The pipeline is using fallback credit, a Claude Platform beta turned on with the header `fallback-credit-2026-07-01`. This error means that more than 5 minutes have passed, so the token can no longer be redeemed. The job has to be sent again without the token.

To keep the credit on future jobs, the developer can retry refusals right away, inside the 5-minute window, and strip the token from any job that has waited longer.